**"Start fresh" in Claude's account settings**

"Start fresh" is the option that closes your personal Claude account without moving any of your work into your Team or Enterprise organization. You find it from your organization account, not the personal one, under Settings > Account > Close your personal account. The closure can't be undone, and the personal account's data will be deleted per Anthropic's data retention practices. For Apple App Store subscribers, "Start fresh" isn't offered until the App Store plan has ended. Close your personal account doesn't appear in Enterprise organizations that have turned on HIPAA readiness or customer-managed encryption keys (CMEK).